**Code review: a pull request to the Claude Code plugin `my-plugin`**

The pull request adds four files. Comments follow, one per file.

**`.claude-plugin/plugin.json`**

```json
{ "name": "my-plugin" }
```

Approved. This is the manifest, home to the plugin's metadata and to any `userConfig` values that Claude Code prompts the user for. `name` is the sole required field, and Claude Code would load the plugin even without the file.

**`commands/about.md`**

```markdown
---
description: Summarize the repository
---

Summarize what this repository does in three sentences.
```

Change requested. A command is a single Markdown file that the user runs by name, and this one would become `/my-plugin:about`. Commands are the older format, though, and `commands/` is for files that already exist. Please write this as a skill: the frontmatter is the same, it still runs by name, and its directory can hold supporting files.

**`hooks/hooks.json`**

```json
{"hooks": {"PostToolUse": [{"matcher": "Write|Edit", "hooks": [{"type": "command", "command": "\"${CLAUDE_PLUGIN_ROOT}/scripts/format.sh\""}]}]}}
```

Approved. This hook automatically runs the bundled `format.sh` after Claude writes or edits a file. You asked whether the folder must be called `scripts/`. It need not be, since the hook finds the script by its `${CLAUDE_PLUGIN_ROOT}` path.

**`output-styles/terse.md`**

```markdown
---
name: terse
description: Answer in as few words as possible
keep-coding-instructions: true
---

Keep every reply short. Skip preambles and summaries.
```

Approved. An output style changes how Claude formats and phrases replies, and `output-styles/<name>.md` is the correct location. Users will find it in `/output-style` as `my-plugin:terse`.